SEP-2640, the Model Context Protocol (MCP) Skills Extension created on 2026-04-23, names four prototype host implementations: gemini-cli (olaservo/gemini-cli#1), fast-agent (evalstate/fast-agent#815), codex (olaservo/codex#1) and Claude Code. Each prototype reads `skill://` resources, the URI scheme conventionally used for skill files served over MCP, and surfaces those skills alongside filesystem skills. The SEP described the Claude Code version as prototyped internally at Anthropic and not yet public. As a Final SEP kept for the historical record, it does not track later changes.